**Annotated listing: reading an MCP-enabled agent definition from top to bottom**

The listing creates a Claude Managed Agents (beta) agent with the Claude PHP SDK 1.0.0 or later. Older versions require a `type:` argument on most `::with()` calls. All `BetaManagedAgents…` classes here are imported from `Anthropic\Beta\Agents`.

```php
$agent = $client->beta->agents->create(
    name: 'GitHub Assistant',
    model: 'claude-opus-5-6',
    mcpServers: [                                              // (1)
        BetaManagedAgentsURLMCPServerParams::with(
            name: 'github',
            url: 'https://api.githubcopilot.com/mcp/',
        ),
    ],
    tools: [
        BetaManagedAgentsAgentToolset20260401Params::with(
            defaultConfig: BetaManagedAgentsAgentToolsetDefaultConfigParams::with(
                permissionPolicy: BetaManagedAgentsAutoPolicy::with(), // (2)
            ),
            configs: [                                         // (3)
                BetaManagedAgentsWebFetchToolConfigParams::with(enabled: false),
                BetaManagedAgentsWebSearchToolConfigParams::with(enabled: false),
            ],
        ),
        BetaManagedAgentsMCPToolsetParams::with(mcpServerName: 'github'), // (4)
    ],
);
```

**(1) Server declaration.** The entry gives the MCP server a name and a URL. It carries no authentication.

**(2) Permission policy.** The policy object is built with an empty argument list, wrapped in the default config, and passed to the agent toolset as `defaultConfig:`. Under the `auto` policy a tool call can pause for your approval, so the code that reads session events has to answer such calls.

**(3) Per-tool switches.** Web fetch and web search each have their own config class, and each is turned off by its own entry in `configs:`. Set `enabled` to true only when the job needs the web.

**(4) MCP toolset.** This second element of `tools:` refers to the declared server by repeating its name, `'github'`.

**What the listing leaves out.** MCP access has three parts, and only two of them, the declaration and the toolset, are on the agent. The third is a vault, an object that holds credentials for the server's URL. It is attached when a session is created, through `vaultIDs:`.

Agents are persistent, so run this call once during setup and store `$agent->id`.